An author of a Model Context Protocol (MCP) server chooses a primitive by purpose. To let the AI take an action, the server provides a tool. To supply context data, it provides a resource, and to offer an interaction template, it provides a prompt. The MCP data layer, which defines message structure and semantics, groups these three under the name server features.